The owner of an online tutoring service keeps a sticky note reminding her to top up her Claude API usage credits by hand. She wants the balance to refill itself, but she also fears that a bug could keep charging her card.

Her organization has standard rate limits, so the fitting feature is auto-reload, which she turns on and configures on the Billing page of the Claude Console at platform.claude.com/spending/billing. Auto-reload lets her set a threshold at which the account automatically charges the card on file to replenish usage credits.

The auto-reload limits deserve careful thought because they do two jobs. They keep the service running continuously, and they also act as a safeguard against unexpectedly high usage that a leaked API key or a mistake in her code could cause.